The Zoom plugin's macOS Lifecycle Workflow describes what a Zoom Video SDK app does while a session is running. Step 5 of the operational sequence reads "Handle remote participant/media updates and view lifecycle." It falls after media has been started and before the app leaves, and it lines up with the flowchart stage "Process participant and media events." The Zoom plugin is a partner-built Claude plugin for planning, building and debugging Zoom integrations.